The CrowdStrike Falcon Fusion plugin for Claude turns a natural language prompt into a Falcon Fusion workflow, according to its Claude marketplace listing. The user describes what to automate. Claude then discovers real action IDs from the live API and authors workflow YAML with the correct schema and CEL expressions. It validates that YAML against the Charlotte JSON schema, imports the workflow to the user's CID, releases it, and triggers execution.